**Zoho Sprints in the Claude marketplace**

Zoho Sprints is one of the connectors listed in the Claude marketplace on claude.com. The listing carries an "Add to Claude" button and sums up the product in one sentence: "Zoho Sprints MCP Server lets AI assistants manage agile projects, sprints, and work items using natural language." MCP stands for Model Context Protocol, and an MCP server is a program that offers tools for an AI assistant to call. A longer description on the same page adds development workflows to the things that an assistant can manage this way.

The listing then separates two matters, the data that the connector handles and the changes that it can make.

On the first, the listing says that the connector can work with projects, sprints, work items, users and related project data. Users appear in this list alongside the units of agile work, so the stated reach covers people as well as the work itself.

On the second, the claim comes with a condition. The connector can create, update and manage sprints, work items and project activities when it has the required permissions. The listing names three verbs and three objects here, and it places the phrase "With the required permissions" ahead of all of them. Reading the two statements together, sprints and work items are the objects that appear in both: the connector works with them, and with the required permissions it also creates and updates them.